Some subagents carry little procedure or domain knowledge of their own, and folding one of them into the main agent often yields only tools. When none of the prompt's lines belong in a skill body, the skill is simply not created. Anthropic's single-agent-loop-kit regards this tools-only outcome for a thin subagent as a good result.